Following insider and congressional trades is one of several jobs that a Claude user can do with a single marketplace plugin. Reading earnings transcripts, screening stocks, retrieving financial statements and checking company fundamentals are among the others. The plugin that handles them is FMP, which is listed on claude.com as a provider of financial market data.